How large a value can the `max_tokens` parameter take with a given Claude model? The Anthropic Terraform provider answers through the `anthropic_models` data source, where every item has an attribute that shares the parameter's name, `max_tokens`, and holds that ceiling. A different question, how many tokens the model's input context window holds at most, is answered by the neighbouring attribute `max_input_tokens`.

```hcl
data "anthropic_models" "limits" {}

output "max_tokens_by_model" {
  value = { for m in data.anthropic_models.limits.items : m.id => m.max_tokens }
}
```